**Q: Our clinical team is nervous about trusting AI output blindly. Does Anthropic say anything about HIPAA or being able to check Claude's answers?**

Anthropic addresses both points on its healthcare solutions page. It says Claude is built on HIPAA-ready infrastructure, with safety guardrails designed for healthcare. On verification, Anthropic states that Claude's answers can be traced back to their source, so a user can check them before acting. The wording Anthropic uses is "HIPAA-ready," and these are the company's own descriptions of Claude for healthcare.